A data engineer at a shipping firm runs a nightly job that catalogs several hundred files uploaded to the Claude API. Every response contains only 20 entries, so the job makes dozens of calls, and he wonders whether files are being held back.

Nothing is missing. Twenty is the default page size of the Claude API's List Files endpoint, `GET /v1/files`. The optional `limit` query parameter sets the number of items returned per page and accepts values from `1` to `1000`. Raising it cuts the number of requests:

```bash
curl "https://api.anthropic.com/v1/files?limit=1000" \
    -H 'anthropic-version: 2026-10-21' \
    -H "Authorization: Bearer $ANTHROPIC_API_KEY"
```

A single page never holds more than 1000 items, so a larger collection still needs the `next_page` cursor from the response. One restriction applies: `limit` is mutually exclusive with `ids[]`, the parameter that restricts results to specific file IDs.